Which accounts, clients or brands are projected to over- or under-spend is a question that the Windsor.ai for Search Ads plugin for Claude answers with a slash command. That command sets ad spend so far this month against budget, and it does so for every connected account, client or brand. Its name is `/pacing`.